Dinner rush is when a food-delivery company needs its Claude traffic to hold up. Order chat runs on Claude Sonnet 5.5 with custom limits, and menu parsing runs on Claude Sonnet 4.6 under a Priority Tier commitment. The plan is to flip both to Claude Sonnet 5.6 on a Friday afternoon.

Two facts change that plan. On the Claude API, Claude Sonnet 5.6 shares its rate limits with Claude Sonnet 5.5, including any custom limits, so order chat keeps the limits it has. Claude Sonnet 5.6 has its own ramp limit, though, so move heavy traffic over gradually instead of all at once.

Menu parsing faces a different problem. Claude Sonnet 5.6 doesn't support Priority Tier, so a company holding a commitment has to plan capacity for that workload without it.